**Security note: limiting what one session can do on a self-hosted Claude Managed Agents server**

An agent's commands run inside the session's container, so two questions matter for a production worker: which credential sits in that container, and whether the worker enforces tool decisions.

**The credential.** Two secrets are in play, with different reach.

| Secret | Server accepts it for | In a session's container? |
| --- | --- | --- |
| `ANTHROPIC_ENVIRONMENT_KEY` | Every session in the environment | No |
| The work item's secret | One session | Yes, in a file |

Instructions for self-hosted sandboxes set `ANTHROPIC_WORK_SECRET`. On a self-hosted server, put the secret in a file that no one but the container's user can read, and point `ANTHROPIC_WORK_SECRET_FILE` at it. This entrypoint, with an example path, expects the launcher to pipe the secret to standard input:

```bash
umask 077
cat > "$HOME/work-secret"
export ANTHROPIC_WORK_SECRET_FILE="$HOME/work-secret"
exec cma-with-egress cma-with-repositories ant beta:worker run ...
```

The file exists before the worker starts. The two `cma-with-` commands are the release archive's scripts for the egress gateway and for cloning repositories.

**The enforcement.** A worker written with the SDK behaves according to the SDK version that it was built on. With the latest version, a tool call that needs approval waits for it, and a call that a policy denies is never run. An earlier version executes all tool calls on arrival, including those two kinds. Build production SDK workers on the latest version.

**Where the two meet.** The samples titled "Run the SDK worker inside the sandbox" read the environment key, so they don't work as written in a container that lacks it. Passing the key in to make a sample run would give one session's container access to the whole environment.